**54 of 54 and 15 of 15 full cache reads**

Full prompt cache reads in every trial came out of an Anthropic test on October 21, 2026, on the Claude Messages API. It used one-word replies in 100,000-token conversations on Claude Opus 5.5, Claude Sonnet 5.5 and Claude Haiku 5.5, and in 5,000-token conversations on those models plus Claude Fable 5.1. The 15 of 15 result was for a mid-conversation system message without any beta header. The 54 of 54 result was for a beta header first introduced mid-conversation, which a first per-message effort change may send.